The Claude client SDK and `ant` CLI releases that default to API version `2026-10-21` are Python 2.0.0, TypeScript 1.0.0, C# 13.0.0, Go 2.0.0, Java 3.0.0, PHP 1.0.0, Ruby 2.0.0, and `ant` CLI 2.0.0. They bring two changes beyond the new default. They include breaking changes that don't depend on the API version, and their license is Apache 2.0 instead of the MIT License.